Two questions come up while processing a Claude Messages API stream: what kind of event is this, and where does this content block belong? The kind is stated twice, once as the SSE (server-sent event) name, for example `event: message_stop`, and once as the matching `type` inside the JSON data. The placement comes from the block's `index`, which corresponds to the slot that the block occupies in the finished Message's `content` array.